`claude_file_viewed` is the Compliance API activity type, described by the ClaudeFileViewed object, that records a user viewing a file in Claude.ai. It is returned by GET `/v1/compliance/activities`. The `claude_file_id` string is required and names the viewed file. Three further fields, `claude_artifact_id`, `claude_project_id` and `filename`, are optional strings that may be null. A fragment of such an activity, with other fields omitted:

```json
{
  "type": "claude_file_viewed",
  "claude_file_id": "claude_file_01HX..."
}
```